An engineer at a logistics company listed two backup models for Claude Code, yet during an outage his request skipped the first one and landed on the second. His company limits which models staff may use.

That limit is the `availableModels` setting, an allowlist of permitted models, and it also filters the fallback model chain, the ordered list of models Claude Code tries when the primary one fails. When Claude Code reads the chain, it drops every entry that the allowlist doesn't permit. Suppose his settings contain:

```json
{
  "fallbackModel": ["claude-sonnet-5", "claude-haiku-5-5"]
}
```

If `availableModels` doesn't permit `claude-sonnet-5`, only `claude-haiku-5-5` remains in the chain. Claude Code doesn't confirm the chain at startup, and `/status` doesn't display it, so he should compare his entries against the allowlist himself and list only models that it permits.